**Q: In the TypeScript Claude Agent SDK, I thought `prompt` only took a string. How do I get several messages into one session?**

A string gives you a single-shot call, but `prompt` also accepts an async generator, which is how streaming input works in TypeScript. Write a generator that yields `SDKUserMessage` objects and hand it to `query()`:

```typescript
import { query, type SDKUserMessage } from "@anthropic-ai/claude-agent-sdk";

async function* messages(): AsyncGenerator<SDKUserMessage> {
  yield {
    type: "user",
    message: { role: "user", content: "Explain in two sentences what a message queue does." },
    parent_tool_use_id: null,
  };
  // Wait here for the user's next message, then yield it.
}

for await (const message of query({ prompt: messages() })) {
  // Handle each message from the session.
}
```

Each `yield` supplies one message. Between yields, the generator should wait until your user sends the next one, so put an `await` where the first comment sits.